When raising a request that passed through a Claude apps gateway with the upstream's support, the values to quote are `upstream_request_id` or `upstream_cloud_request_id`. The first is available if the gateway server runs Claude Code v2.1.295 or later, and the second needs v2.1.311 or later. Any such ID sits in the same audit record as the response status and the upstream that served the request, and that record is the `inference` event.